Fixing a thinking budget by hand is not an option on Claude Haiku 5.5, Claude Sonnet 5.6, Claude Opus 5.6 or Claude Fable 5.2, since they don't accept the manual mode. On Claude Opus 4.6 and Claude Sonnet 4.6 the same mode is deprecated, and models after those two do not take it. It belongs to earlier Claude models, where a request pairs `budget_tokens` with `thinking.type` set to "enabled". Anthropic calls this mode extended thinking.